An application security engineer has just been handed an AI-generated report of a possible login bypass. He is drafting a checklist for what his team should do next and would like to see how a large company handled the same moment.

Comcast's response, described in Anthropic's article of October 6, 2026, gives him a sequence. After Claude Mythos Preview flagged a critical authentication vulnerability in a public-facing platform, Comcast engineers did the following:

1. They validated the finding against the running application.
2. They confirmed that the underlying security issue could be reached in practice.
3. They traced the root cause.
4. They implemented remediation.
5. They verified that the vulnerability had not been exploited before the fix.

Validation came first. Comcast's Noopur Davis said that a finding becomes a vulnerability only after validation confirms the underlying issue.